A member of your organization has just asked Claude to use a connector's tool through your Claude Enterprise MCP tunnel, and you have 2 minutes to find that call in the proxy's log. Docker Compose installs use this command in the deployment directory:

```bash
docker compose logs --since 2m mcp-proxy | grep "request completed"
```

Helm installs use `kubectl`, substituting a custom install name for `mcp-tunnel`:

```bash
kubectl -n mcp-tunnel logs -l app.kubernetes.io/component=gateway \
  -c mcp-proxy --prefix --tail=-1 --since=2m | grep "request completed"
```

Both filter `mcp-proxy` output for `request completed`.